"This stack is three months old, and I deployed yesterday." A contractor for a museum audio-guide company noticed this while chasing a failed **Test setup** reading "Anthropic could not assume the verify role". He had altered `RoleDigest` in the AWS CloudFormation command from the Claude Console's **Connect storage** dialog.

The bucket is Amazon S3 customer-owned storage for Enterprise Frontier Safeguards (beta). When the successfully deployed stack predates the first deploy for this bucket, as **Created time** on **Stack info** shows, `BucketName` on the **Outputs** tab decides the next move:

* **It names a different bucket:** don't touch the stack, and run the dialog's command for the bucket being set up.
* **It names the bucket being set up:** the deploy modified a stack that belongs to another bucket. He should run nothing further and contact his Anthropic account team at once.